After loading help articles for his company's phone assistant, a support-content manager sees that the processing job reports only part of its work as successful. He is tempted to run the whole job again, but first he wants to understand what the result means.

The `embedding-status` skill in the Telnyx AI plugin, available in the Claude marketplace, covers this moment. The job he is looking at is a Telnyx knowledge base embedding task, and the skill explains the status of a task that already exists. Partial success is among the statuses it explains. It then recommends the next diagnostic check to make.

The skill does this without starting another task. The manager can therefore use `embedding-status` to interpret the existing embedding task and learn what to check next, and no second task is launched along the way.